**Why a Claude Tag command ran as a normal prompt**

When a message meant as a command gets handled like an ordinary request, check whether extra words were added. In Claude Tag, a message such as `@Claude !mute for now` is an ordinary prompt because the added text breaks the match. Six commands work only when nothing else accompanies them after the mention: `!help`, `!configure`, `!restart`, `!status`, `!mute`, and `!unmute`. Send the bare form, such as `@Claude !mute`, to get the action.